**`matcher` on events without matcher support (Claude Code hooks)**

The `matcher` field filters when a Claude Code hook fires, but only on events that support it. On an event that has no matcher support, Claude Code silently ignores the field. `Stop`, `UserPromptSubmit`, `PostToolBatch` and `CwdChanged` are among these events, and a hook on any of them fires on every occurrence, whatever `matcher` value sits in the configuration.